# Decision guide: interpreting a row of RBAC role permissions

The Anthropic Terraform provider (public beta) exposes an RBAC role's permissions through the `anthropic_rbac_role_permissions` data source. Its read-only `items` list holds rows of two parts: `resource`, what the permission applies to, and `action`, a string naming what the permission grants on that resource. The vocabulary of `action` follows the resource kind, so the kind is the first thing to check.

**Is the resource an `organization`?** Sort the action into one of three types.

- A name matching `permission_*` is an admin-panel permission entitlement.
- `capability_access_all` and `capability_access_all_ga` are blanket capability-access modes.
- A name such as `chat` is a product-feature entitlement.

**Is the action `capability_access_all_ga`?** Read it as narrower than `capability_access_all`. According to the provider's documentation, it grants the subset of the `capability_access_all` entitlements that are for stable features, as that subset stands at permission-check time. Do not read model access into it, since it grants no model-access entitlements.

**Is the resource a `connector` or `all_connectors`?** Three readings are possible. `use` or `always_allow` is a tool-access action, `grant` is the scope action, and `interactive` or `managed` is an authentication-method action.

**Is the resource a `connector_scope` whose `scope` looks like a hash?** This is the usual case. The field names an OAuth scope, and it follows the encoding rule that also applies to `tool_name` on `connector_tool` rows. Any scope with characters outside `[a-zA-Z0-9_-]`, or one colliding with a reserved form, is server-encoded as a stable `{prefix}_{32-hex}`. Since `:` and `/` are routine in OAuth scopes, most of them are displayed this way.